Users tell Nadia that her coding agent "hangs" at times. She can't say whether the agent is waiting on the model or doing something else, and she has been guessing from the gaps between messages.

Claude Managed Agents (beta) on Amazon Bedrock marks model calls in the session event stream, `GET /anthropic/v1/sessions/{session_id}/events/stream`, with two span events. `span.model_request_start` is emitted when the agent initiates a model request. Its fields are `type` (`"span.model_request_start"`), `id` and `processed_at`, a date-time string giving when the request started. `span.model_request_end` is emitted when a model request completes.

With these two markers, Nadia can switch on a "contacting the model" indicator at the start event, switch it off at the end event and log `processed_at` for each request that begins.